# Worked example: cleaning up after a finished project in Claude Code

Mara has finished a project in `~/work/repo`. What remains is a background session with ID `7c5dcf5d`, a signed-in Model Context Protocol (MCP) server named `sentry`, and the local history of the project.

She starts with the session list:

```bash
claude rm 7c5dcf5d
```

The background session disappears from the list. Claude Code can refuse this deletion because of a session's worktree, though it does not in her case. The conversation itself is not gone: `claude rm` leaves the transcript on her machine, and `claude --resume` can still open it.

Next is the MCP server. Mara had authorized it with `claude mcp login sentry`, which runs a configured server's OAuth flow without the interactive `/mcp` panel and supports HTTP, SSE and claude.ai connector servers. The matching command clears the stored OAuth credentials:

```bash
claude mcp logout sentry
```

Transcripts call for a different tool. `claude purge` deletes a project's local Claude Code state, including transcripts, task lists, debug logs, file-edit history, prompt history lines and the project's entry in `~/.claude.json`. She previews first and then confirms item by item:

```bash
claude purge ~/work/repo --dry-run
claude purge ~/work/repo -i
```

The long form of `-i` is `--interactive`. Had she wanted no confirmation, `-y` or `--yes` would skip it. Running `claude purge` with no path would have let her choose from an interactive list, and `--all` would have applied to every project.